**How to Start a CodeRabbit Review in Claude Code**

These steps take a developer from setup to a first code review with the CodeRabbit plugin for Claude Code.

**Step 1: Set up the CodeRabbit CLI.** The CodeRabbit command-line interface (CLI) is a prerequisite. It must be both installed and authenticated before the plugin is used.

**Step 2: Work in a Git repository.** Any Git repository is suitable, and the plugin is free to use.

**Step 3: Ask for the review.** There are two ways to do this. One is the plugin's command, typed in Claude Code:

```
/coderabbit:review
```

The other is an ordinary request in natural language. Each of the following is an example:

- "Review my code"
- "Check for security issues"
- "What's wrong with my changes?"

**Step 4: Pick a scope.** The scope is the set of changes that the review covers. The `/coderabbit:review` command supports four:

1. All changes.
2. Only changes that have been committed.
3. Only changes that have not been committed.
4. A comparison against a specific branch, such as `main`.

A developer in the middle of editing might choose the uncommitted scope to look at work in progress. Someone finishing a feature branch might instead compare against `main`. If the CodeRabbit CLI has been installed but not yet authenticated, the prerequisite in step 1 is still incomplete and should be finished before either kind of review.